An agent on Claude Fable 5.2 that needs a new tool after several turns should leave the `tools` parameter alone, because the API's prefix check covers it. Put the addition or removal in a `role: "system"` message. For a change that names a tool by reference, the `mid-conversation-tool-changes-2026-07-01` header works on platforms that support it. On Microsoft Foundry, Claude Models on Google Cloud (Anthropic managed), Claude Platform on AWS and the Claude API, send the `inline-tools-2026-09-15` beta header. This beta feature is called mid-conversation tool changes.